**Our team prototypes on the Claude API, but production has to run on Microsoft Foundry. Will we lose token-by-token streaming when we move?**

You keep it. Message streaming, in which the Messages API sends a response incrementally instead of all at once, works with every Claude model. It is available on Microsoft Foundry, the Claude API, Amazon Bedrock, Claude Platform on AWS, and both Google Cloud offerings: Claude Models on Google Cloud (Anthropic managed) and Claude Models on Google Cloud (Google managed). On the Claude API you turn it on by setting `"stream": true` when creating a Message, and the response arrives as server-sent events (SSE). One caveat matters if AWS enters your plans later: Amazon Bedrock's `bedrock-runtime` endpoint supports streaming too, but it does not stream plain server-sent events.